An IT operations lead at a publishing company is retiring a dozen machine sign-in rules and wants a spreadsheet of which workspaces each rule served. His script reads those values from the response after each retirement, and the column comes back blank.

This is how the Claude API's beta Archive Federation Rule endpoint behaves. A federation rule binds an external OIDC identity to Anthropic and mints tokens for a workspace where the rule is enabled. Calling `POST /v1/organizations/federation_rules/{federation_rule_id}/archive` clears the rule's workspace targeting: both `workspace_id` and `workspace_ids` are emptied. The archived rule no longer holds those values, so he should note each remaining rule's workspace IDs before archiving it. The call requires an OAuth access token with the `org:admin` scope and does not accept Admin API keys.